Encoding structure and accountability into teamwork was a problem that Asana's teams were iterating on years before the company introduced any AI agents. Their eventual answer placed each task, project, goal, and conversation in a web of relationships in which owners, contributors, and dependencies are all defined. Asana calls the result the Work Graph® model.